**Where the "Clear cache" button is for Claude on Android**

When a message or email drafted by Claude shows no sharing options on an Android phone, emptying the app's cache is one thing to try. The control lives in Android's settings for installed apps. Find "Claude" in that list of apps and select it, go into "Storage & cache," and then tap the option labeled "Clear cache." That sequence clears the cache of Claude for Android.